A test-automation contractor named Oluwaseun inherits a Go project that has Claude operate a desktop application. The client library was last updated in October 2025, at version 1.16.0. The customer now wants a newer Opus model, a newer generation of the desktop-control capability, and automatic handling of long sessions.

One release of the Anthropic Go SDK (anthropic-sdk-go) brought these together. Version 1.19.0, dated 2025-11-24, added support for five things: Claude Opus 4.5, Effort, advanced tool use features, autocompaction and Computer Use v5.

For this project, Claude Opus 4.5 is the newer model, Computer Use v5 matches the desktop-control request, and autocompaction is the feature to look at for long sessions. Because his pinned 1.16.0 predates that release, Oluwaseun's first step is to upgrade to 1.19.0 or later, which also makes Effort and the advanced tool use features available.